Database restores at a hosting company run through a support agent written in Go. A restore lasts many minutes, so the developer added a homemade `check_status` tool for the model to poll.

The Claude Messages API offers async tools for this case. The agent answers the restore call right away with a `tool_result` whose status is running, then sends another `tool_result` for the same call once the restore ends. The required wait tool is what Claude calls when it has nothing else to do or say until a result arrives. The Go code leaves that call unanswered while it waits, and no request stays open. In the Go SDK:

```go
client := anthropic.NewClient(option.WithMaxRetries(10))

// an entry in tools
{OfWaitTool20261101: &anthropic.WaitTool20261101Param{MaxWaitSeconds: anthropic.Int(600)}}

// on the anthropic.ToolResultBlockParam
Status: anthropic.ToolResultBlockParamStatusRunning
```

Ten retries make it less likely that a short API overload stops the loop during a restore. No beta header applies, and `status` can't share a block with `is_error`.